"Which questions does the cheap mode get wrong?" a manager at a bus-scheduling software company asks. The developer of their Claude API route-planning assistant cannot produce a list, because each eval run with reduced thinking fails on a different handful of routes.

One sentence from cost-search practice on Claude Platform accounts for it: "shallower thinking fails wherever the margin is thin." Lowering Claude's effort does not knock out one fixed group of cases. Any case that passes only narrowly is exposed, and which of those cases tips over changes from run to run. The honest answer to the manager is that no stable list exists. To judge the effort cut, the developer repeats the team's own eval several times and checks aggregate non-inferiority, that is, whether the overall score holds up against the current configuration. Per-case reads are never the basis for the decision.